Owen administers a repository with many saved procedures for Claude Code and is auditing what Claude sees before anyone runs anything. He needs to know which procedures announce themselves in the conversation and which stay out of it.

For Claude Code skills in a regular session, the answer depends on the frontmatter of each `SKILL.md`. By default, a skill's description is in context. It is also in context with `user-invocable: false`, the setting that lets only Claude invoke the skill. With `disable-model-invocation: true`, which stops Claude from invoking the skill on its own, the description is not in context. The three cases agree on the body: the full skill content loads when the skill is invoked. Owen can therefore count descriptions for every skill except those marked `disable-model-invocation: true`.